Chat and Cowork unified (claude.ai chat with Cowork's features) does not capture all of its users' activity in the Claude Enterprise Analytics API. Some activity, such as voice mode, can still be reported under chat or Cowork. Activity can also split between products on the day a user starts with the feature or has it turned off, and how it splits is not guaranteed. A user can therefore appear in both sets of counts, including weekly and monthly counts whose window holds both kinds of activity, even on different days.